**Verification of the transparency log is a choice**

Verification lets an organization check its Access Transparency transparency log (beta) for itself, and nothing obliges it to do so. Anthropic maintains this append-only, signed record of Access Transparency events whether anyone verifies it or not. The steps are open to an auditor too: hand over a sample of events, and the auditor can verify them using an API key with the Activity Feed scope.